An engineering manager designing a usage table needs to know which numbers each row offers and why the largest consumers appear first. In the Claude API's Get Token Usage By Dimension endpoint (`GET /v1/organizations/analytics/usage`, in beta), every row carries a `usage` object with these metrics:

- `uncached_input_tokens`: uncached input tokens processed
- `cache_creation`: input tokens for cache creation
- `cache_read_input_tokens`: input tokens read from the cache
- `output_tokens`: output tokens generated
- `total_tokens`: the count across all token types
- `requests`: API requests in the row's scope
- `server_tool_use.web_search_requests`: web search requests made

The default `order_by` is `total_tokens`, so that value decides the ranking unless she chooses another order. She calls the endpoint with an API key that has the `read:analytics` scope or with an Admin API key. It is unavailable to organizations with HIPAA readiness enabled.